**Decision guide: `/ship` or `/steward` after a Claude Code watch fails to start**

Your pull request is open or your branch is ready, yet Claude isn't following up. In Claude Code, that follow-up is a watch: Claude's continuing work on a pull request, started by `/ship` after its review or by typing `/steward`. When none starts, Claude gives the reason, in a message that can include `I can't watch`, `/steward didn't start.`, or `is running on pull request`.

**First, is the pull request or branch ready?**

* *Is the pull request's branch checked out in this session?* If not, check it out.
* *On GitHub, does the branch have a pull request?* If not, `/steward` is the wrong command, because it doesn't open one.
* *Does the pull request carry a PR Steward label, such as `claude-pr-steward-watching`?* The label keeps a watch from starting. To take the pull request over, stop PR Steward and pull the branch.

**Second, which command restarts things once the cause is fixed?**

| Situation | Command |
| :- | :- |
| The message tells you to run `/ship` again | `/ship` |
| Your branch on GitHub has no pull request | `/ship` |
| Any other case | `/steward` |

Choosing `/steward` starts the watch without a second review of your change. It needs an existing pull request, so if your branch has none, open one before typing it.

**Third, did you name a base branch the first time?** Include it again with either command, for example:

```
/ship origin/develop
```